"Blank page syndrome," the fear of starting a new project without knowing where to begin, can be reduced when an agent generates the initial scaffolding. Repetitive work spanning multiple files can be automated too, and tests can be written, run and corrected automatically. Anthropic's JetBrains case study attributes all three of these abilities to the JetBrains coding agent, Junie.